**Checking whether a stored MCP login still works**

Priya maintains a support agent that reaches a ticketing tool through an MCP server. Her only way of learning that a customer's stored OAuth login has gone stale is to wait for a run to break.

The Claude API has a beta endpoint that tests the login on request:

```
POST /v1/vaults/{vault_id}/credentials/{credential_id}/mcp_oauth_validate
```

It validates an MCP OAuth credential kept in a vault by probing it live against the MCP server configured for that credential. Two path parameters identify the target: `vault_id` is the vault that contains the credential, and `credential_id` is the unique identifier of the credential to validate. Priya sends the request with the header `anthropic-beta: managed-agents-2026-04-01` and reads the overall verdict from the `status` field of the response, which is `"valid"`, `"invalid"` or `"unknown"`.